**I wrote in my notes that the EFS verify, transcripts and review roles have identical KMS rights, all routed via S3. Anything to fix?**

One correction: the verify role has an extra grant. In the CloudFormation template for a customer-held Amazon S3 bucket with Claude Platform's Enterprise Frontier Safeguards (EFS), all three roles share an `EncryptAndDecryptThroughS3` statement. It allows `kms:GenerateDataKey` and `kms:Decrypt` on the stack's KMS key (`RetentionKey`) only when `kms:ViaService` equals `s3.${AWS::Region}.${AWS::URLSuffix}`.

The verify role, used for "Test setup" and later checks, adds this statement:

```yaml
- Sid: DescribeBucketKey
  Effect: Allow
  Action: kms:DescribeKey
  Resource: {"Fn::GetAtt": [RetentionKey, Arn]}
```

It carries no `kms:ViaService` condition. The transcripts and review roles have no `kms:DescribeKey` grant.